Before recommending a phone add-on to her team, an operations analyst wants a plain inventory of what it can do, sorted into categories she can put on one slide.

AgentPhone, a connector in the Claude marketplace that gives AI agents their own phone line, exposes five groups of capabilities over MCP. Phone numbers covers buying, listing, attaching and managing US and Canada numbers. Messaging covers sending and receiving with threads, replies, media and group chats. Calls can run with a built-in AI or the user's own webhook, with full transcripts. Agents can be created with their own number, voice, greeting and behavior. Contacts and usage covers an address book and tracking of message, call and number usage. Those five headings give her the slide.